The Lifecycle Workflow of the `zoom-meeting-sdk-react-native` skill describes an embedded Zoom meeting in a React Native app as five stages in a fixed order:

```
init -> auth -> join/start -> in-meeting -> cleanup
```

Initialization comes first and authentication second. The app then joins or starts the meeting, passes through the in-meeting stage, and ends with cleanup. The skill belongs to the partner-built Zoom plugin in Anthropic's anthropics/knowledge-work-plugins repository, and it links the details at `concepts/lifecycle-workflow.md`.